The grader's reasoning sits beside each grade on an extra hillclimb results page, with one exception. For cases in the test split, the held-out set, the judge explanation is linked as a file and never embedded. The page is a static HTML file built beyond `report.html` during an eval hillclimb, the round-by-round improvement of a Claude app, where the session proposing changes must not see held-out content.